A tool call in a Claude Managed Agents session can wait for a person's decision. This happens under the `always_ask` policy, and it also happens under the `auto` policy if the server arrives at no determination. A developer attached through the ant CLI's `ant beta:sessions connect` (version 1.32.0 or later) sees the pending approval because the terminal's input line turns into **Allow tool call?**